**I'm new to chatbots and labelled my Zoom Team Chat card's button "Click Here". My reviewer flagged it. What should the wording be?**

Name the action that the button performs. The Zoom plugin's message card reference, found in the anthropics/knowledge-work-plugins repository, recommends labels that are clear and action-oriented, and its examples are "Approve Request", "View Details" and "Cancel Order". It advises against vague labels, and "Click Here" is one of the three it lists, along with "OK" and "Button". If your button opens more information about a request, "View Details" fits the recommendation. Button text is also limited to 40 characters, and all three recommended examples fit within that.